The head of security at a mid-sized firm has budget for one AI-related project this year and must choose where to begin. Uber's Chief Information Security Officer, Philip Martin, was asked where defenders should focus next in securing AI systems, in an interview Anthropic published on October 13, 2026. His first priority was real-time detection and intervention. He described it as getting as close as possible to the human entering a prompt in a harness, so that a warning can be given directly to that person. Martin offered two sample messages. One was "You probably don't want to do that." The other was "The tool this model is about to call, the place it's about to connect to, is probably not something you want to happen."